**`doctor` and its `API:` line**

The `claude self-hosted-agent-proxy doctor` command checks Claude Code's self-hosted Agent Proxy, and its `API:` line tells you whether a new Agent Proxy key was accepted. On the proxy's VM, run it as the proxy's account with the key file:

```bash
sudo -u agent-proxy -H /var/lib/agent-proxy/.local/bin/claude self-hosted-agent-proxy doctor --key-file /etc/agent-proxy/agent-proxy-key
```

The check passes when the `API:` line ends in `answered and took the agent proxy key`. Any other ending means you should look up the error that the proxy reports.